**Q: I work in procurement and keep hearing that some local firms were authorized to resell Claude from the start. Which companies were they?**

Anthropic named nine launch partners for the reseller program of the Claude Partner Network, split across two countries. The five in Japan were Classmethod, KDDI iret, NEC Corporation, Nomura Research Institute (NRI) and Serverworks. The four in Korea were Samsung SDS, LG CNS, Megazone Cloud and SK AX. As resellers, these companies sell Claude directly to their customers and hold the commercial relationship. This is the initial list, and Anthropic said at launch that it would add more partners and countries in the coming months.